A developer starting a new integration that reports an organization's Claude usage should build on the Usage and Cost Analytics API and its `GET /v1/organizations/analytics/usage` endpoint. The older option, which aggregates an organization's Messages API usage into time buckets, is part of the legacy Usage and Cost API and carries a Legacy label, and existing integrations that rely on it can be migrated. That older Claude API endpoint is Get Messages Usage Report, `GET /v1/organizations/usage_report/messages`.